Setting the `tools` parameter on a Claude API request makes the API insert a special system prompt that enables tool use. The developer does not write this prompt, but its tokens are billed: they are added to the normal input and output tokens when the request's total cost is calculated. The count depends on the model and on `tool_choice`. On Claude Opus 5, it is 286 tokens for `auto` or `none` and 406 for `any` or `tool`. When no `tools` are provided, a tool choice of `none` adds 0 system prompt tokens.